# Lookup sheet: from admin label to setting name for Claude artifacts

An administrator sees labels in organization settings, while the Claude Compliance API endpoint `GET /v1/compliance/organizations/{organization_id}/settings` identifies each enforced setting by `name`. Labels can change and can differ from one organization to another.

## Under "Artifact types"

Each flag tells whether members can create artifacts of one of Anthropic's built-in types.

| Label | `name` |
|---|---|
| "Data" | `artifact_type_dashboards_enabled` |
| "Design" | `artifact_type_design_enabled` |
| "Docs" | `artifact_type_docs_enabled` |
| "Motion" | `artifact_type_motion_enabled` |
| "Sheets" | `artifact_type_sheets_enabled` |
| "Slides" | `artifact_type_slides_enabled` |
| "Whiteboard" | `artifact_type_whiteboard_enabled` |

The "Data" label maps to a name containing `dashboards`, an example of what that type includes. The "Design" row does not describe standalone Claude Design, whose flag is `claude_design_enabled`.

## Sharing and visibility

"Organization-wide sharing" is `artifact_organization_wide_sharing_enabled`, for sharing an artifact with the whole organization. "Viewer activity" is `artifact_presence_enabled`, for seeing who is viewing an artifact. "Email invitations outside your organization" is `artifact_outside_organization_invites_enabled`; it does not govern invitations within the parent organization, which a separate setting controls.

## Artifacts installed as apps

Three names begin with the subject rather than a type:

- `artifact_install_as_app_enabled` reports whether members can install artifacts as apps in Claude Desktop.
- `artifact_app_permissions_enabled` reports whether such apps can ask members for permission to use desktop features like notifications and keyboard shortcuts.
- `artifact_app_full_access_enabled` reports whether such apps can ask members for full access to their computer.